# Code review: a permission handler that gets bypassed (Python Agent SDK)

**Submitted code**

```python
from claude_agent_sdk import ClaudeAgentOptions
from claude_agent_sdk.types import PermissionResultAllow, PermissionResultDeny


async def gate(tool_name, input_data, context):
    path = input_data.get("file_path", "")
    if tool_name in ["Write", "Edit"] and path.startswith("/system/"):
        return PermissionResultDeny(
            message="System directory write not allowed", interrupt=True
        )
    if tool_name in ["Write", "Edit"] and "config" in path:
        input_data["file_path"] = f"./sandbox/{path}"
    return PermissionResultAllow(updated_input=input_data)


options = ClaudeAgentOptions(allowed_tools=["Write", "Edit"], can_use_tool=gate)
```

**Blocking: remove `Write` and `Edit` from `allowed_tools`.** In the Python Agent SDK, `can_use_tool` is the `ClaudeAgentOptions` field for an async permission callback. Allow rules approve calls before that callback runs, so the tools that `gate` is meant to control must not also appear in `allowed_tools`. Pass this to `ClaudeSDKClient` instead:

```python
options = ClaudeAgentOptions(can_use_tool=gate)
```

**Approved: the deny branch.** Returning a `PermissionResultDeny` is how a handler blocks a call, and this one correctly covers `Write` and `Edit` on paths starting with `/system/`.

**Suggestion: make the redirect explicit.** A handler rewrites a tool's input through `updated_input`. Building a new dict in its own return statement shows the redirect clearly and leaves the last line as the unchanged pass-through:

```python
safe_path = f"./sandbox/{path}"
return PermissionResultAllow(updated_input={**input_data, "file_path": safe_path})
```

**Note: neighboring fields.** `ClaudeAgentOptions` is a dataclass whose fields all have defaults, and several others concern tools, prompts and permissions: `tools`, `disallowed_tools`, `system_prompt`, `mcp_servers`, `strict_mcp_config`, `permission_mode`, `permission_prompt_tool_name`, `hooks`, `sandbox` and `ask_when_auto_mode_cannot_check`. If the goal is simply to block a tool outright, `disallowed_tools` does that.